Plugin marketplaces in Claude Code became subject to a naming check in version 2.1.280. Some marketplace names are reserved, and a marketplace whose name imitates one of those reserved names is handled in two ways. An attempt to add it is refused. If it had been added before, Claude Code stops loading it.